Service tier support on the Claude API covers seven select models. The Claude Opus entries are `claude-opus-4-8`, `claude-opus-4-7`, `claude-opus-4-6` and `claude-opus-4-5-20251101`; the remaining three are `claude-fable-5`, `claude-sonnet-4-6` and `claude-haiku-4-5-20251001`. The feature is legacy. On the Messages API it needs a Priority Tier commitment, which is no longer sold, and it is not available for Managed Agents.